**Why would cutting scientists' paperwork matter to patients?**

Anthropic's case study of Bluenote, a company that builds Claude-powered AI agents for life sciences, makes the link through time. Its argument is that "Every hour saved from administrative tasks is an hour that scientists can dedicate to innovation." The case study presents the collaboration between Bluenote and Anthropic as a source of hope for patients waiting for life-saving treatments. It then describes a vision of the future in which AI augments human expertise, so that medical breakthroughs happen faster and reach the people who need them most. That outcome is offered as a forward-looking vision in the case study.